**If I turn on `compact-2026-09-04`, does my keep-last-N window start working with Claude's preserved thinking?**

Not while it only drops turns. A sliding window like this removes the oldest turns whole:

```python
messages[-N:]
```

The Claude API's prefix check, which verifies that the conversation before a replayed `thinking` block is unchanged, reports this as `rolling_truncation`, kind `blocks_removed`. The `prefix_diff.py` script shows `messages[0..k] removed`.

Under the `compact-2026-09-04` beta, on-demand compaction does keep the thinking, but the window has to summarize the older turns rather than just discard them. Without that beta, no client-side form keeps the thinking.